`workflows.max_open_runs` sets how many dynamic workflow runs one session can have open on a self-hosted Claude Managed Agents server. The environment variable form is `CMA_WORKFLOWS__MAX_OPEN_RUNS`. It accepts values from `1` to `10` and defaults to `10`, which means the default is also the maximum and an operator can only lower it. When a session has reached the limit, the server refuses to start another run for that session.